**Q: Do I have to rewrite my `computer_20251124` integration now, or can it wait? We want to try Claude Opus 5.6 soon.**

It can wait until you change models. An integration built on either beta version of Claude's computer use tool, `computer_20251124` or `computer_20250124`, keeps working as is on the models listed for that version. Claude Opus 4.7 with `computer_20251124` is one such pairing.

Claude Opus 5.6 is different: it accepts the `computer_toolset_20260801` toolset but not your version, so upgrade before you switch. The same applies to any model that takes the toolset and lacks support for the version you use. Make the migration changes together, including dropping the beta header, changing the `tools` entry, updating your agent loop and resizing screenshots yourself.